**Q: Unpaid overtime is always time-and-a-half, correct? Checking how the wage-hour-qa skill in Anthropic's claude-for-legal employment-legal plugin handles it.**

That is not how the skill computes it. Citing 29 C.F.R. §778.110(b), it says an employee who was paid straight time for every hour, overtime hours included, but got no premium is owed only the half-time premium. An employee who was not paid for the overtime hours at all is owed 1.5 times the regular rate on those hours.

```
OT premium owed = 0.5 × regular rate × OT hours    [if straight time already paid for OT hours]
                = 1.5 × regular rate × OT hours    [if OT hours were unpaid]
```

The skill tells Claude to state which pay posture it assumes before computing. It calls this choice between 0.5× and 1.5× the most common error in the computation.